With lunch approaching, a board game publisher's developer sees a test call fail on the replacement containers. He plans to delete them, eat, and fix the settings file in the afternoon.

That plan covers half the recovery. In a no-gap Docker Compose change to a Claude Enterprise MCP tunnel, a second Compose project, named in the shell variable `NEW`, starts from the same directory as the first. A failed check in steps 2–4 (new proxy, new tunnel client, tool-call test) calls for two actions.

First, remove the new project before trying again:

```bash
docker compose -p "${NEW:?}" down
```

Second, undo or correct the edit immediately. Both projects share the directory, so the first project reads the same files when it restarts. A restart over lunch would load the faulty edit in `config/` into the project that is still serving his colleagues.